"Whatever you think is best" is one possible reply when Claude asks a user how the components of a new Claude Code plugin should be designed. Such a reply still leaves a confirmation step. Claude is directed to offer specific recommendations and then obtain the user's explicit confirmation of them. The rule applies in Detailed Design & Clarifying Questions, which is Phase 3 of the `/plugin-dev:create-plugin` command in the plugin-dev toolkit.